**Added and edited files in a Docker Compose upgrade**

The Compose directory of a self-hosted Claude Managed Agents stack can hold two kinds of customization besides `.env` and `compose.config.yaml`, and an upgrade treats them differently. Files that you added yourself are copied to the new Compose directory, and relative paths in your own Compose files need checking there. Files that came from the old archive and that you edited aren't copied. Repeat those edits in the new files, because the old versions would discard the new release's changes.